It is Friday evening, and Darnell, who is building a scheduling app for dog groomers, has an hour free. He wants to try guided agent building and expects to lose half of it to setup.

Starting launch-your-agent, Anthropic's Claude Code skill for building on Claude Managed Agents, takes three shell commands:

```bash
git clone https://github.com/anthropics/launch-your-agent.git
cd launch-your-agent
claude
```

Then he types:

```
/launch-your-agent
```

There is nothing to install for the skill itself. The skills live in `.claude/skills/`, and Claude Code picks them up automatically when it runs inside that folder. That is why the `cd launch-your-agent` step comes before `claude`. Darnell does need Claude Code already installed and signed in.